**Q: I set heap memory mode for audio, video and share raw data in my Zoom Meeting SDK Linux bot, not just for audio. Is that what's recommended?**

Yes. The Zoom plugin's `meeting-sdk/linux` skill says to always use heap mode for raw data, because large frames can otherwise overflow the stack. Its example sets the same value, `ZoomSDKRawDataMemoryModeHeap`, on all three fields of `rawdataOpts`:

```cpp
init_params.rawdataOpts.videoRawDataMemoryMode = ZoomSDKRawDataMemoryModeHeap;
init_params.rawdataOpts.shareRawDataMemoryMode = ZoomSDKRawDataMemoryModeHeap;
init_params.rawdataOpts.audioRawDataMemoryMode = ZoomSDKRawDataMemoryModeHeap;
```

Here `init_params` is the `InitParam` object that you pass to `InitSDK(init_params)` when the bot initializes the SDK, so assign these three fields ahead of that call.